**How to pass a Managed Agents listing through a job queue**

Some pipelines fetch one page of results per queued job, so that no single worker holds a long loop. With Claude Managed Agents (beta, header `anthropic-beta: managed-agents-2026-04-01`), what each job message carries decides whether the next job succeeds. These steps apply to list endpoints on the `page`/`next_page` scheme, which most Managed Agents lists use.

1. **Start without a cursor.** The first job sends `limit`, the most items a page may hold. If the endpoint supports sorting, it can also send `order` as `asc` or `desc`.

2. **Copy the cursor untouched.** A cursor is an opaque value that the API hands out in `next_page`. The following job sends that value as the `page` query parameter. Despite its name, `page` isn't a number, so a worker can't work out the next value by adding one.

3. **Store `order` beside the cursor.** The cursor encodes the sort direction of the request that created it. A worker that pairs it with the other direction gets a 400. Read `order` from the message and not from configuration that someone may edit mid-run:

```json
{ "page": "<next_page from the last response>", "order": "asc" }
```

4. **Let the other settings vary.** Filters and `limit` aren't bound to the cursor. A worker short on memory can request a smaller `limit` than its predecessor did and still use the same cursor.

5. **Stop on `null`.** When a response has `next_page` equal to `null`, the listing is exhausted and no further job is queued.

To reverse the sort direction, discard the queued cursors and begin again at step 1 with the new `order`.